Only production servers are on the draft list of trusted addresses at a laundromat-booking company. The developer who wrote it forgot two things: teammates open the Claude Console from the office, and a housekeeping job on a separate machine calls the Admin API.

Both matter under IP allowlisting (beta), which denies covered requests from addresses outside the organization's list. In a Claude Platform organization, the allowlist restricts UI access to the Claude Console. It also covers two organization APIs, the Admin API and the Compliance API, when the key covers only this organization. If the job uses such a key, its machine's public address belongs on the list, along with the office network.

A Claude Enterprise organization's own IP allowlist covers the Admin API and the Compliance API under the same condition: a key that covers only that organization.